`q` is an optional parameter of the `claude://code/new` link, which opens the Claude Code new-session composer in the Claude mobile apps for iOS and Android. Its value is the text to prefill in the composer, and that value must be URL-encoded. The name `prompt` is accepted as an alias for `q`. The link works only for accounts with Claude Code access.

```
claude://code/new?q=Fix%20the%20failing%20test
```